**Claude Platform on AWS has "AWS" in its name, so AWS is the only data processor for my prompts, correct?**

That's a mistaken reading. Anthropic operates Claude Platform on AWS and acts as the data processor for inference inputs and outputs. AWS's processing covers billing and identity metadata under the marketplace model, and Anthropic's data use terms apply to you as a customer.

If having AWS as the sole data processor is a requirement, choose AWS-operated Claude in Amazon Bedrock (`bedrock-mantle`), which serves the Messages API at `/anthropic/v1/messages`. On Bedrock, AWS is the processor and Anthropic does not retain inference inputs or outputs. One condition spans both platforms: the data retention requirement for Covered Models, a group that includes Claude Opus 5.6, applies on each. Bedrock features also follow the Amazon Bedrock release schedule.